**From custom artifact to software you run yourself**

*Question:* Developer here. A planner we prototyped as a custom artifact in Claude has earned a permanent home, and I want to run it myself. What's the path?

*Answer:* There are two steps. Ask Claude for the artifact's code, then build the full version in Claude Code. That's the route for turning a custom artifact, the interactive page Claude built for your request, into software you run outside Claude. The other way out is the HTML export, found under Export in the artifact's title menu. In that exported copy, the parts that save entries, use Claude, or use connected tools stop working, which matters if your planner depends on any of them.